**Incomplete block: same display rule on both handoff paths**

The incomplete block is the piece of a refused response that was still unfinished when the refusal came. Under Resumable Messages (Claude API, beta), an app removes it from its display on either path to another model. On a token retry, the other model never sees that block. With server-side fallback, the block doesn't stay in `content`, while the complete blocks of the model that refused do stay.